An elevator maintenance firm keeps its repair tickets behind an Amazon Bedrock AgentCore Gateway, on a target named `tickets`. A supervisor wants to approve each lookup, so the developer added a per-tool setting under the name `search_tickets`. Lookups kept running unapproved.

The agent uses Claude Managed Agents, in beta on Amazon Bedrock, where an entry in an MCP toolset's `configs` (C#, Go: `Configs`) applies only if it carries the tool's exact gateway name. The gateway builds that name as `<target>___<tool>`, where the target is what sits behind the gateway and the separator is three underscores. The entry must be named:

```
tickets___search_tickets
```

With that name, the entry's permission policy of `{"type": "always_ask"}` takes hold. The shorter name matched no tool and raised no error, so the tool had been following the toolset's `default_config` (Java, PHP: `defaultConfig`; C#, Go: `DefaultConfig`).